A university librarian named Tomás built a tool server over a catalog of research papers and wrote a test question asking for the title of a paper on a certain topic. Months later, a newer paper on that topic matched the description too, and the stored answer was no longer the only correct one.

Anthropic's mcp-builder skill, in the anthropics/skills repository, covers this in its MCP Server Evaluation Guide, which requires answers to be stable. Questions should draw on old content and "closed" concepts that always return the same answer, such as conversations that have ended, projects that have launched, or questions already answered. A question may also fix a time window to insulate it from change. The guide's own example fits Tomás: when asking for a paper name, be specific enough that the answer is not confused with papers published later.